**Q: What are the pieces of a Claude Code setup, and which do I build first?**

Anthropic calls the ecosystem around the model the harness, and its May 2026 article on large codebases says the harness is built from five extension points: CLAUDE.md files, hooks, skills, plugins and MCP servers. Each serves a different function. Two additional capabilities round out the setup: language server protocol (LSP) integrations and subagents. According to Anthropic, the order in which teams build these matters, because each layer builds on what came before. CLAUDE.md files, the context files that Claude reads automatically at the start of every session, come first.